Build-connector, a skill in Anthropic's Small Business plugin, instructs Claude to ask for only the access a job needs when connecting an owner's tool. Requesting full access because it is simpler than working out the minimum is listed as a failure. The skill's reason is that a connector with write access to the system of record, the tool holding the business's authoritative data, can do damage the owner has no way to reverse or even notice. The narrow scope is to be stated in plain terms before anything is created.